`agent.thread_context_compacted` on a session's primary thread matters for dynamic workflows in Claude Managed Agents (beta). The agent prints a workflow, the plan it wrote for a workflow run, from its own context. After this event has appeared on the primary thread, the workflow may no longer be in that context, and the agent may be unable to print it. Loss is possible at that point, though not certain.